**Adding lines, attaching files and clearing tags via Claude**

Adding a document line, adding a journal line, attaching a file and clearing the tags on an entity are four accounting tasks with matching tool names in a Claude marketplace plugin. In that order, the tools are `add_document_line`, `add_journal_line`, `attach_file` and `clear_entity_tags`. They sit alongside sales tax, creation and deletion tools in the listing for stub, the accounting plugin for Claude found on claude.com.